**When Claude Tag setup shows a message instead of the next step**

An Owner who is connecting Claude to a Slack workspace through Claude Tag setup may be stopped by a message where the following step should have appeared. The setup flow covers pairing the Slack workspace, connecting GitHub and buying usage credits when those steps apply, and launching. Whichever message turns up, its fix is written down in one place: the Setup errors entries on the Claude Tag troubleshooting page, which cover all messages that setup can show. Claude Tag setup requires the Owner role on a Team or Enterprise plan.